**Reading LEDGER `exportFormat` values in TRES Finance**

Some TRES Finance export codes do not match their report names. BASIC_RAW_TRANSACTIONS produces the Transaction Ledger, EXTENDED_RAW_TRANSACTIONS produces Realized Gains & Losses, RECONCILIATION produces Ledger Reconciliation, and PRE_SYNC_JOURNAL and POST_SYNC_JOURNAL produce ERP Pre-Sync and ERP Post-Sync. Others track the name: COST_BREAKDOWN_RAW_TRANSACTIONS for Cost Breakdown Raw Transactions, COST_BASIS_ROLL_FORWARD for Cost Basis Roll Forward, ASSET_ROLL_FORWARD for Asset Roll Forward, MT940 for MT940 Statement, and ROLLUP_BREAKDOWN for Rollup Breakdown, which requires extra parameters. All ten are `exportFormat` values for LEDGER reports in the tres-report-create skill's catalog.